**Q: What file formats come out of the Investment Banking plugin's teaser skill? I heard the slide version is optional.**

That's correct. The output step of the teaser skill, part of the Investment Banking plugin in Anthropic's anthropics/financial-services repository, lists three formats for the anonymous sell-side teaser. The first is a Word document (.docx), kept to one page with clean formatting. The second is a PDF version, which is the one meant for distribution. The third is a PowerPoint version on a single slide, and it is the only one that the skill marks as optional. Output is the fourth and last step, coming after the anonymization check.